**Finding out what a settings parser actually read**

To see why a Claude Code plugin script is getting the wrong values from its settings file, print what was parsed to stderr and flag anything unexpected, such as an `enabled` value other than `true` or `false`:

```bash
echo "  enabled: $ENABLED" >&2
echo "  mode: $MODE" >&2

if [[ "$ENABLED" != "true" ]] && [[ "$ENABLED" != "false" ]]; then
  echo "⚠️  Unexpected enabled value: $ENABLED" >&2
fi
```

Plugin-dev's plugin-settings parsing guide pairs this output with a dump of the raw frontmatter to stderr and with bash tracing through `set -x`.